Someone testing Anthropic's Small Business plugin is grading a recorded setup session. The owner named a tool, and Claude immediately began building a third-party link without asking. The tester needs to know whether that passes.

It fails. The example file for the `smb-onboard` skill has pass criteria for Branch C, the case where a tool has no native connector and connects through Zapier. One criterion requires Claude to check the native connector directory before offering Zapier, as the `build-connector` skill's own Step 2 specifies. Another says `build-connector` runs only after the owner chose it, never by default.

The sample transcript shows a passing version. Claude asks whether to connect ServiceTrade now or start with Google Calendar and add ServiceTrade later. The owner replies, "Let's just do ServiceTrade," and only then does Claude say, "Good — running `build-connector` now."